A backend engineer named Tomás is adding Zoom Cobrowse to a travel booking company's help desk. His token code works, and he reaches the question of how long each login token should stay valid. Making tokens last a long time looks convenient, because he would need to create new ones less often.

The Zoom plugin, a partner-built Claude plugin in Anthropic's knowledge-work-plugins repository on GitHub, recommends otherwise. The JWT authentication guide in its `cobrowse-sdk` skill lists this guideline for Cobrowse JWTs, the tokens that authenticate with the Cobrowse SDK: "Issue short-lived tokens."

Tomás therefore gives each JWT a short lifetime and has his server issue a new one when another is needed. The same guide tells him where this happens: the tokens are generated server-side with the SDK key and SDK secret, and the SDK secret is never exposed client-side.